`@server.skill` is the decorator in the illustrative server-side Python SDK example of SEP-2640, the Model Context Protocol (MCP) Skills Extension proposal created 2026-04-23. Its argument is the skill path, and the decorated function returns the local directory holding the skill's files. The skill path determines the `skill://` URI at which `SKILL.md` is served. The example comes from non-normative guidelines for SDK maintainers.

```python
@server.skill("git-workflow")                 # → skill://git-workflow/SKILL.md
def git_workflow():
    return Path("./skills/git-workflow")

@server.skill("acme/billing/refunds")         # → skill://acme/billing/refunds/SKILL.md
def refunds():
    return Path("./skills/refunds")
```